Before an onboarding plan drafted by Claude reaches anyone else, the HR person who requested it verifies it. Dates, names, and systems are matched against every cited file first. Then come the leave addendum for the hire's location, a comparison with an earlier hire's plan, and questions to the hiring manager on anything marked "to confirm." Errors are reported to Claude in that same chat with a request for a fix. Anthropic's AI Fluency course calls this kind of evaluation discernment.